A software architect at a museum is drafting naming conventions for stored exhibit notes. He asks whether capital letters matter in a document's location, whether two documents can share a location, and how long one may be.

The rules come with the read-only `path` attribute of the `anthropic_beta_bedrock_memory` data source in the Anthropic Terraform provider (public beta). A memory is a text document inside a memory store, and `path` is its hierarchical path within that store, such as `/projects/foo/notes.md`. A path always starts with `/`. Paths are case-sensitive, so `/projects/foo/notes.md` and `/Projects/foo/notes.md` are different paths. Each path is unique within a store, so two memories in one store cannot share it. The maximum length is 1,024 bytes, and he writes his conventions to stay within that limit.